A memory layer for AI agents that is portable and owned by the user is offered in the Claude marketplace on claude.com. The plugin's tagline reads "Portable, durable memory for every AI agent you use." The plugin that presents itself this way is Vertiso Memory, and the words "portable" and "user-owned" come from its own marketplace listing.